**Q: Quick check on vaults in the Claude API beta: deleting and archiving are two separate calls, correct?**

Correct. Deleting a vault uses the `DELETE` method on the vault's path, while archiving uses `POST` on its `/archive` subpath. They are two of six Vaults endpoints, in which `{vault_id}` is the ID of one vault:

```http
POST   /v1/vaults                      # Create a Vault
GET    /v1/vaults                      # List Vaults
GET    /v1/vaults/{vault_id}           # Retrieve a Vault
POST   /v1/vaults/{vault_id}           # Update a Vault
DELETE /v1/vaults/{vault_id}           # Delete a Vault
POST   /v1/vaults/{vault_id}/archive   # Archive a Vault
```

The path `/v1/vaults/{vault_id}` serves three operations by method: `GET` retrieves the vault, `POST` updates it and `DELETE` removes it.